**My Claude Managed Agents session finished slightly over its budget. I assumed a hard cap would cut a request off mid-flight. Is this a bug?**

It's expected behavior. Claude Managed Agents (beta) enforces a session budget between model requests, not in the middle of one. The request that pushes the running total across `max_list_cost` is allowed to complete, and the session then stops issuing new model requests. As a result, the final list cost (everything the session consumed, priced at public list rates) can end up a fraction above the cap. With an `amount` of `"125"`, which is $1.25 because the unit is US cents, a final total slightly over $1.25 is normal. The session then pauses and goes idle with the stop reason `budget_reached`.